**"Unpublish" on a Claude chat artifact**

"Unpublish" revokes access to a legacy chat artifact that was made public with "Publish" on a Free, Pro, Max, or Ultra plan. Two consequences are permanent. The same artifact can't be published again, so sharing it later means creating a new artifact. Any personal and shared storage data that the artifact used is also permanently deleted.